# Checklist: a Claude Code mod's interface doesn't appear

When a mod's drawing is missing, check the limit for the place where it belongs. A tree here means the elements that a mod's `ui.render` hook returns.

**Anywhere: is the tree too large?** It isn't drawn when it exceeds any of these:

- 32 levels of nesting below the root element
- 20,000 elements and text children
- 262,144 `Raster` cells, summing `columns` × `rows` for each `Raster`
- 2 MiB of PNG or RGBA bytes over all `Image`s

**Above the prompt: do the rows add up?** Stacked rows pool their elements, `Raster` cells, and `Image` bytes against those one-tree figures.

**Above the question dialog: how many rows do all mods use?** The terminal allows 12, and the Desktop app and VS Code extension allow 48, counted at 40 columns wide. Past that, the dialog opens without your elements.

**In a pane: how wide is the terminal?** If the user didn't ask for the pane, placement starts at 144 columns, or at 110 once they have opened it.

**As a Desktop app backdrop: how complex is the `Svg`'s `source`?** It isn't drawn in any of these cases:

- Tags nest beyond 128 levels, with the root `<svg>` as one. Unquoted attribute values can inflate this count, so quote them all.
- It has more than 512 `fe` filter elements, such as `<feMergeNode>`.
- It has more than 256 `<pattern>`, `<mask>`, `<clipPath>`, and `<marker>` elements combined.
- The deepest level multiplied by the link count exceeds 4,096. Links are those four element types plus `<use>`, capped at the number of `id` attributes.